**Where Claude Code remembers your effort choice**

Pick an effort level in the VS Code extension's model picker and Claude Code records it for the model you have selected. The same happens when, in an interactive session on your own machine, you save a level as the default through the `/effort` command or the effort slider in `/model`. The recorded value is one of `low`, `medium`, `high`, and `xhigh`, kept separately per model. It is written to the settings key `modelSettings`.